# Troubleshooting: Web Fetch won't open a page in Claude Desktop on 3P

**Symptom:** In the Claude tab of Claude Desktop on third-party (3P), Web Fetch, the built-in tool for retrieving a URL, fails to open a page.

**Every fetch is refused.** The egress allowlist `allowedEgressHosts` may be unset or empty, and in that state the Claude tab refuses all fetches. Check the key's name too: a Claude apps gateway, and any Claude Desktop version before 19.28495.0, uses the earlier name `coworkEgressAllowedHosts`. If Web Fetch is routed through your own MCP server, look there instead, because that server makes the requests and the allowlist doesn't limit them.

**Subdomains work and the bare domain doesn't.** A wildcard stands for one or more leading labels, so `*.example.com` covers `a.example.com` and `a.b.example.com` and leaves out `example.com`. List the bare domain as its own entry.

**A listed URL fails after a redirect.** The app checks redirect targets against the list as well, so the destination host must be allowed.

**An internal site is refused.** Under the entry for public web pages, `{ "host": "*", "tools": ["WebFetch"] }` (version 20.3155.0 or later), Web Fetch refuses a site when the app finds that its name leads to an address on your private network. Listing the host by name opens it. Listing doesn't help for private IP addresses, one-word names such as `wiki`, or names ending in `.internal`, `.local`, `.lan`, or `.intranet`, which the Claude tab refuses regardless.

**The host is allowed and still unreachable.** Your perimeter firewall is a separate, outer layer and may be blocking it.